**Q: I'm about to shrink my agent's host allowlist. Will it lose the files and the GitHub repo I attached? Should I add github.com to be safe?**

It keeps them, and you don't need to add that host for the attached repository to remain available. In a Claude Managed Agents (beta) cloud environment, three kinds of attached resources stay available to the agent whatever `allowed_hosts` contains: files, memory stores, and GitHub repositories.

Listing a host has a cost. Each entry in `allowed_hosts`, the host list of a `limited` environment, is open to code in the sandbox, including for uploads such as `git push`. Reserve the list for hosts the agent needs beyond what you attached.